"Helpers Control YOUR Streams Only" is the first critical timing rule in the Zoom plugin's singleton hierarchy guide for the Video SDK on Windows. The video helper's `startVideo()` and `stopVideo()` start and stop your camera, not anyone else's. Seeing another user's video means subscribing via that user's Canvas or Pipe.

```cpp
sdk->getVideoHelper()->startVideo();  // Starts YOUR camera
sdk->getVideoHelper()->stopVideo();   // Stops YOUR camera

IZoomVideoSDKUser* remoteUser = ...;
remoteUser->GetVideoCanvas()->subscribeWithView(hwnd, ...);
```